**Q: Under what conditions does the `/diff` pane in Claude Code refuse to run a repo's git filter drivers?**

In the diff mod's bundled build, every git command that may read the working tree first switches off the filter drivers named in the repository's own config when any of these holds:

- The sandbox is on, was asked for in any settings tier, or ran this session.
- The session is in scrub mode.
- The cloud, a runner other than the self-hosted runner, or Remote Control started the session.
- Desktop withholds the folder's settings.
- A settings file in any tier can't be read.

A kill switch in the bundled build turns this protection off, and git then runs the repository's filter drivers.